**Claude Sonnet 5 vs Claude Sonnet 5.5 pricing: what differs?**

Only cache reads. A cache read is the charge for input tokens that prompt caching serves from an already cached prompt. Claude Sonnet 5.5 charges half as much as Claude Sonnet 5 for these, and it charges the same as Sonnet 5 for everything else. The Sonnet 5.5 cache-read price is $0.10 USD per million tokens. If you've seen $0.20 USD per million attached to Sonnet 5.5, that was its launch price. Cache-read prices differ by model, so use the $0.10 figure for Sonnet 5.5 only and look up the rate for any other Claude model separately.